**Does programmatic tool calling always save money?**

*Our support agent makes one tool call per turn, sometimes two in sequence. I heard programmatic tool calling lowers costs across the board, so I plan to switch it on.*

Your pattern is one where it didn't help. Programmatic tool calling on the Claude API has Claude invoke tools from a script in a code execution container (tool version `code_execution_20260120` or later). In Anthropic's internal evaluations on a production Claude model, one test was τ²-bench, covering airline, retail and telecom domains, where a turn involves one or two sequential tool calls. Scores stayed the same, and cost rose by roughly 8 percent. Workflows made of sequential single calls gain nothing from the feature.